**Questions and answers: why Triple Whale picked Claude 3.7 Sonnet**

*Which model did Triple Whale make its default for agents?*
Triple Whale, an ecommerce analytics company featured in an Anthropic case study, selected Claude 3.7 Sonnet after extensive testing.

*What decided the choice?*
The deciding quality was the model's ability to hold context and stay accurate when working through large, complex numerical datasets.

*How large are those datasets?*
Maksim Gorev, AI Engineer at Triple Whale, said: "Our agent workflows require analyzing massive amounts of data—up to 150,000 tokens worth of dashboards and metrics." The case study gives the same ceiling, stating that the agents process up to 150,000 tokens of complex financial and marketing data.

*How did other models compare, in Triple Whale's view?*
Gorev's assessment was: "Most AI models lose context when processing large volumes of numerical data, but Claude consistently maintains accuracy and provides trustworthy insights. During our evaluations, Claude produced the most reliable results without distorting figures." This is Triple Whale's claim, drawn from its own evaluations.

*How much do the agents do on their own?*
According to the case study, Triple Whale's Claude-powered agents autonomously plan and execute up to 1,000 different analytical steps.

*Why does numerical accuracy matter so much to this company?*
Brands using Triple Whale base critical business decisions on the metrics its agents report. The case study names three such areas: marketing spend, inventory management and growth strategies.